**Plugin skills in Claude Cowork are customizable**

A plugin skill in Claude Cowork, such as /org-planning from the Human Resources plugin, is a starting point. You can customize it with your own practices and expertise, or save what you've done as a skill of your own. This prompt offers both routes:

```
Make what we've done in this task so far into a skill, or edit the /org-planning skill with my feedback.
```

After a few minutes of conversation, the skill runs with your standards from then on.